# Support reply: preparing an empty marketplace before the first upload

Hi Dana,

You asked whether your new, still-empty marketplace can be configured through the Plugins API before your team publishes anything. It can, provided you use an Enterprise Admin API key for your Claude Enterprise organization.

Start with the ID. `GET /v1/organizations/plugin_marketplaces` shows a marketplace even when it has no plugins, and the ID it returns is what you later use to upload into the marketplace or to filter the plugin list. One marketplace behaves differently: the library marketplace stays off the list until something has been created in it, either in claude.ai or through the API. Once you have an ID, `GET /v1/organizations/plugin_marketplaces/{marketplace_id}` fetches that marketplace alone. Both reads need `read:plugins`, and the Python SDK's `list` pages for you as you iterate.

Then set the default, which takes `write:plugins`:

```python
client = anthropic.Anthropic()

for marketplace in client.organization.plugin_marketplaces.list(owner_type="organization"):
    print(f"{marketplace.id}: {marketplace.name}")

marketplace = client.organization.plugin_marketplaces.update(
    "marketplace_01Lp8uM5qS1yG6tV3aW4kQ7r",
    default_installation_preference="available",
)
```

That call is `POST /v1/organizations/plugin_marketplaces/{marketplace_id}`, and the response is the marketplace. Doing it early works because plugins that arrive later pick the default up: each one lacking its own organization-wide setting reports it as `organization_installation_preference`.

Two cautions before you run it. The marketplace must belong to the organization; `manual` and synchronized ones both qualify, while a member's personal marketplace answers `403`. Also, `default_installation_preference` is mandatory and is the only field the update takes. You can write a different value afterward, but never `null`. As in claude.ai, a marketplace that has received a default keeps one.

Regards,
Platform team